**Our CI went red again because of a flaky Playwright test. If I ask Claude to sort it out with Kane CLI Agent Tests installed, is that what kane-failure-triage is for?**

Yes, that request falls within its scope. The `kane-failure-triage` skill in the Kane CLI Agent Tests plugin is meant to be used only when the user asks to fix, debug or triage a failing or flaky test of these kinds: end-to-end, UI, browser, Playwright, Cypress or Kane CLI. A red build caused by such a test also counts. The skill's first step is to classify the failure. The plugin's Claude marketplace listing also says that Claude triages failures without weakening the checks.